Fearing lost work whenever a pod disappears, the developer of a spreadsheet-modeling assistant wrote a script that zips the agent's files after every message and unzips them before the next.

On self-hosted Claude Managed Agents for Kubernetes, a pod going away doesn't call for that script. By the sandbox chart's defaults, each session has a 10 GiB volume for `/workspace`. The volume stays after the session's pod goes away, so the session's next message finds its files. It is normally freed by events such as archiving or deleting the session, or an error that ends it.

The storage class affects cleanup. If its reclaim policy is `Retain`, a volume's disk and the files on it outlast any deletion, even an uninstall of the stack. The developer should check that policy before assuming that a removed session took its spreadsheets with it.